An administrator who maintains a team's tooling settings gets a message: one developer can't run the check for stale assistant instructions that a colleague uses every week.

The check is `/doctor prompt-audit` in Claude Code, which reports outdated or conflicting content in instruction files such as CLAUDE.md. Two conditions decide whether it is available. First, it requires Claude Code v2.1.283 or later, so the administrator should confirm the developer's version. Second, the audit runs through the `/claude-api` skill that comes bundled with Claude Code. The command is unavailable while that skill is turned off, whether through the `skillOverrides` setting or with `disableBundledSkills`. If either setting has disabled it, the developer needs the `/claude-api` skill turned back on before the audit can run.